**Q: What do active, deprecated and retired actually mean for a Claude model when I see them in Terraform? Can we still call a deprecated one?**

In the Anthropic Terraform provider, each item from the `anthropic_models` data source reports one of three stages in `model_lifecycle`.

- `active` means the model is available, open to new adopters, and not scheduled for retirement.
- `deprecated` means the model is headed for retirement and closed to new adopters, but organizations with existing access can still call it.
- `retired` means the model is no longer available, and inference requests that name it fail. It stays in the catalogue as the historical record of its retirement.

Your organization can therefore call a `deprecated` model if it already has access. An organization that would be a new adopter cannot.